Yuki looks after a single VM that hosts her department's research agent. She needs to restart the container this afternoon, and a colleague is halfway through a long conversation with the agent that he doesn't want to lose.

In the docker-compose setup from the Claude Cookbook's "Hosting your agent" notebook, which runs a Python Claude Agent SDK agent behind a FastAPI server, the conversation survives. Compose mounts `./sessions` at `/data`, where the transcripts and the server's session ID map are stored, and the volume mount keeps `/data` through the restart. She can confirm it by restarting and posting to the same session:

```bash
cd hosting/docker && docker compose restart && sleep 3
curl -N -s -X POST http://localhost:8000/sessions/demo-1/messages \
-H 'Content-Type: application/json' \
-d '{"prompt":"Summarize what we have discussed so far."}'
```

In the sample run on `claude-sonnet-4-6`, the agent summarized both turns from before the restart.